`description` and `argument-hint` are two fields in the YAML frontmatter of a Claude Code slash command, the optional settings block at the top of the command's Markdown file. The `description` field holds a brief description for /help. The `argument-hint` field documents the arguments the command takes. The plugin-dev command-development skill gives `"Review code for issues"` and `[pr-number] [priority]` as the respective example values:

```markdown
---
description: "Review code for issues"
argument-hint: [pr-number] [priority]
---
```